**`Value()` or `Raw()`: which do I call on a block's `Type` in C#?**

That depends on whether you want the enum member or the text. In v13 of the Anthropic C# SDK, the `Type` of a union class such as `ContentBlock` offers both. `Value()` returns the enum member, which suits comparisons and replaces the v12 string check:

```csharp
// v12
if (block.Type.GetString() == "tool_use") { }

// v13
if (block.Type.Value() == ContentBlockType.ToolUse) { }
```

`block.Type.Raw()` returns the string. It also returns the string for a type that your SDK version has no enum member for, so use it when you need the type's name as text whether or not the SDK knows it.